**Q: Is `example.com/forum` a valid `blocked_domains` entry for `web_fetch` in Claude Managed Agents? I only want to keep the agent out of the forum.**

It isn't valid. In Managed Agents, a domain listed for the `web_fetch` tool cannot include a path, and `/forum` is a path. The rule covers both lists: `blocked_domains`, the hosts the tool can never reach, and `allowed_domains`, the only hosts it can reach. You can list `example.com`, but that blocks the host rather than just the forum.

The no-path rule for `web_fetch` is a difference from the Messages API, so review any list you carry over from Messages API requests. Web domain restrictions in Managed Agents are in Beta and require the `managed-agents-2026-04-01` header.